**Thinking: status, platforms and ZDR**

Claude's thinking feature, set through the `thinking` field of a Messages API request, has stable status on seven platforms:

- Claude API
- Amazon Bedrock
- Amazon Bedrock (bedrock-runtime)
- Claude Platform on AWS
- Claude Models on Google Cloud (Anthropic managed)
- Claude Models on Google Cloud (Google managed)
- Microsoft Foundry

The feature is eligible for zero data retention (ZDR), although restrictions apply to Covered Models.